Tomás writes internal tooling for a hospital supply firm. His manager has asked for a button in the helpdesk app that logs an employee out of Claude, and Tomás needs the exact request to put behind it.

For a Claude Enterprise organization, the Admin API call is a POST to the member's `sign_out` path, with the member's ID in place of `{user_id}`:

```
POST /v1/organizations/users/{user_id}/sign_out
```

Because the endpoint is in beta, as announced in the Claude changelog on Nov 5, 2026, the request also needs a beta header. Tomás must include this one exactly:

```
admin-user-sign-out-2026-10-08
```

With both pieces in place, one press of his button signs the member out of Claude on every browser and device while leaving that person in the organization.